**What is Hermoso? I saw it among the Claude plugins.**

Hermoso is a plugin listed in the Claude plugin marketplace at claude.com/marketplace/plugins/hermoso. Its listing presents it as a way to do advertising and marketing work from Claude, and describes the package as "Seven Hermoso connections in one plugin." The connections named there include Ad Research, Ads Reporting, Ads Manager, Social Scheduler and Creator Campaigns. Together, by the listing's account, the plugin covers researching ads in a market, reporting on your ad accounts, managing campaigns, scheduling posts, running creator campaigns and putting a website live.